Security incident response is fast-moving, tedious and heavy on documentation, yet the majority of it can be automated given the right context, according to Anthropic Deputy CISO Jason Clinton. More than a year before his CISO guide to agentic AI, Anthropic acted on this by pointing Claude at the process. It granted read-only access to PII-free production logs, Slack access for opening the incident channel and running the process, and Google Doc drafting for the postmortem once an incident was resolved. Those three tools equipped Anthropic's incident response agent.